Right after `/compact`, a Claude Code status line script may find that the token breakdown by category has turned into `null` or into a set of zeros, and it stays that way until another API call happens. A conversation with no API response yet also gives `null`. The field behaving this way is `context_window.current_usage`, and both states mean empty. A `jq` fallback maps `null` onto the same value as the zeros:

```bash
input=$(cat)
echo "$input" | jq -r '.context_window.current_usage.input_tokens // 0'
```